**We deployed the corrected values, but the CA that setup made for us is marked revoked on the right tunnel's page. Can that wait for cleanup, and can I discard the old fingerprint?**

Neither. If an Owner finds your install's certificate authority (CA) fingerprint revoked under **Certificates** on the correct Claude Enterprise MCP tunnel, and setup issues your server certificate, replace the CA that setup created now.

Record the old fingerprint. If a wrong tunnel is involved, use it when comparing fingerprints with that tunnel's installs and when an Owner revokes credentials there. Keep the CA on the wrong tunnel if another install there prints the same fingerprint, because revocation immediately fails requests on installs still using it. Research preview tunnels in claude.ai need release 3.0.0 or later.